# Four mistaken beliefs about routes on a Claude Enterprise MCP tunnel

A route is the line that maps a name to an internal MCP server in the tunnel stack, as in `docs: http://docs-mcp.example.corp:8080`. These assumptions about routes are wrong.

**"The route opens only my MCP endpoint."** It opens every path served on that internal host and port, and it opens them to Claude and to any process able to reach the proxy. For that reason, the only proper targets are MCP servers that require OAuth, plus their authorization server when sign-in needs it.

**"Going over the route limit just drops the extras."** With more than 100 routes, the tunnel client can't connect at all, and not one of its routes works. There is also a floor: the stack needs at least one route. Names are limited to lowercase letters, digits, and hyphens.

**"My server certificate works today, so it covers the new route."** Each route brings a new hostname. A wildcard certificate, like the one that the setup component provides, already includes it. A certificate of any other kind must be renewed with one that covers the added hostname too.

**"Changing `http://` to `https://` is enough for a TLS upstream."** The proxy also has to trust the certificate authority (CA) behind that server:

- For a public CA, or a CA that you added to the proxy's image, set `upstream.tls.include_system_cas` to `true`.
- For any other private CA, set `upstream.tls.ca_file` to a bundle containing it, mounted in the proxy's container. If the bundle already holds CAs, leave them in.